**HTTP 502 and other statuses in Claude Code's proxy refusal**

`HTTP 502`, or any status besides 407 (credentials missing) and 403 (host refused), in Claude Code's "proxy refused the connection" artifact error means the proxy didn't open the tunnel for a reason of its own. One such reason is that the proxy failed to reach the artifact host.

```text
the proxy refused the connection to the artifact's content host (HTTP 502)
```

Look the status up in the proxy's logs to find the cause.